**Minimal diff to turn on message threads in my Python Claude call?**

Two additions to the Messages API request: a `thread` parameter and the `message-threads-2026-08-12` beta header, which the Python SDK takes through `betas`.

```python
client = anthropic.Anthropic()

first = client.beta.messages.create(
    model="claude-opus-5-6",
    max_tokens=1024,
    messages=[{"role": "user", "content": "Draft a packing list for a ski trip."}],
    thread={"type": "create"},
    betas=["message-threads-2026-08-12"],
)
```

Your response handling stays as it is, because what comes back is the usual message. On later turns you send only the new messages and the previous response's `id`, and the API rebuilds the whole conversation on the server before calling the model. The feature is in beta, and the header belongs on every request of the thread, including the continuing ones.